The IT lead at a design agency has two Bundles in Claude Tag. One should be available everywhere in the agency's Slack, and the other is meant only for the billing team's channel. He had planned to attach the first one channel by channel. The beta Attach Bundle endpoint of the Claude API makes that unnecessary: a Bundle attached to a Slack workspace can be used in the workspace and in every channel inside it, so a single attach with `type: "slack_workspace"` covers the whole agency. For the billing Bundle he uses `type: "slack_channel"`, because a Bundle attached to a Slack channel can be used in that one channel only.